Amara edits a gardening magazine and keeps a large set of reader questions, tagged easy, medium and hard, for testing a model. A script has confirmed that the rows are well formed, yet she still doesn't know whether the questions and answers themselves are any good.

Tier 2 of the task audit in Anthropic's eval-audit-and-sweep skill, in the anthropics/cwc-workshops repository, handles that with a close read of a sample. Claude is told to draw roughly twenty to fifty tasks, stratified across category or difficulty labels if they exist and otherwise uniformly at random. Amara's tags would serve as the strata. The per-task checks, such as whether success criteria are unambiguous and labels are correct, apply to that sample and not to the full set. Claude should also recommend that the user read a handful of tasks, because a second pair of human eyes catches things no checklist does.